**Q: Our services all use B3 for trace propagation. I assumed the Anthropic SDK sends its own header regardless, but the Claude API's spans aren't joining our traces. What's wrong?**

The anthropic SDK doesn't bypass your configuration. It writes trace context through your application's global OpenTelemetry propagator, the component that serializes trace context into headers. When that propagator is configured for a different format such as B3, the Claude API can't read the result.

Add the W3C trace-context propagator as well, alongside B3. The request then carries a `traceparent` header, which the API uses to parent its SERVER span under the SDK's CLIENT span. The API's spans also require a destination registered in the Console and are available on the Claude API only. Both SDK and API tracing are in beta.